`allowed_domains` names the only hosts that a Claude web tool can reach, and `blocked_domains` names hosts that the tool can never reach. With the Messages API, a developer sets one of these fields directly on the `web_search` tool or the `web_fetch` tool inside the request. This form of web domain restrictions has Available status for all models, and no beta header is listed as required for it in the Messages API.